`$client->beta->files` gives PHP code access to the files of a Claude Managed Agents session through two methods used in sequence. `list()` takes the session's `sesn_` ID as `scopeID`, along with `betas: ['managed-agents-2026-04-01']`, and returns entries in `data`. `download()` takes one entry's ID and returns content that `file_put_contents` can save. Both are beta calls in the Claude PHP SDK.

```php
$files = $client->beta->files->list(
    scopeID: 'sesn_abc123',
    betas: ['managed-agents-2026-04-01'],
);
$content = $client->beta->files->download($files->data[0]->id);
file_put_contents('output.txt', $content);
```